A junior engineer has a backlog of bug tickets and a codebase she barely knows. Setting aside days to read through it is not an option, so she would like to pick up how it works while the tickets get closed.

The Explanatory Output Style plugin from the Claude marketplace fits that goal. When it is enabled, Claude provides 2-3 key educational points about her codebase as it writes code, so she learns about the project while completing tasks. She installs the plugin and then works on her tickets with Claude as usual.

There is a cost to weigh. The plugin increases token usage, because the instructional points are additional output on top of the code itself. If she or her team watch token consumption, they should expect it to rise while the plugin is enabled.